**Worked example: resuming a conversation that used Remote Control**

Priya spent the afternoon on a refactor in Claude Code and followed it from her phone through Remote Control, the feature that connects the Claude app or claude.ai/code to a session on her laptop. The next morning she resumes on a train with patchy Wi-Fi:

```bash
claude --continue
```

Resuming with `claude --continue` or `claude --resume` makes Claude Code reconnect to the Remote Control session recorded in that conversation. This time it prints:

```text
Couldn't reconnect to your Remote Control session. Retry, or start a fresh session without --resume.
```

The message tells Priya that reconnection failed for a reason that may be temporary, such as a network interruption or a server error. Claude Code can't confirm whether yesterday's remote session still exists. Her local session keeps running without Remote Control, so she continues the refactor in the terminal.

She has two ways forward. Typing `/remote-control` retries the connection. Starting a new session with `claude --remote-control` creates a new Remote Control session. Once the train reaches a station with a steady signal, she runs `/remote-control`.

Suppose instead that the server had answered and reported the previous session gone. Priya would not have seen the "Couldn't reconnect" text at all. Claude Code would either have started a new session in its place or shown this:

```text
Previous session is unavailable — run /remote-control to start a new one
```